A support operations manager named Tomás is opening a new billing line and retiring an old returns line, and he wants an internal admin tool to do both instead of clicking through screens.

The Zoom Contact Center API, as inventoried in the Zoom plugin of anthropics/knowledge-work-plugins, covers the whole life of a queue with five operations on two paths. The collection path lists and creates; the path with `{queueId}` acts on one queue.

```
GET    /contact_center/queues            listQueues
POST   /contact_center/queues            queueCreate
GET    /contact_center/queues/{queueId}  getAQueue
PATCH  /contact_center/queues/{queueId}  queueUpdate
DELETE /contact_center/queues/{queueId}  queueDelete
```

For the billing line his tool calls `queueCreate`. For the returns line it calls `queueDelete` with that queue's ID. Later edits go through `queueUpdate`, which uses PATCH, and `getAQueue` reads the result back. All paths sit under `https://api.zoom.us/v2`.